**Remembering between runs in the guided demo**

Carrying information from one run to the next is the final ability given to the agent in the guided demo of Anthropic's `anthropics/agent-sdk-workshop` repository. A memory tool and a context-injection hook provide it, and both are found in the Python file `memory.py`. To activate them, the learner flips `ENABLE_MEMORY` in `config.py`, the only file that gets edited, and this step marks Stage 3.